**Q: Can a Claude Code hook call a tool on one of my MCP servers directly, or do I need a wrapper in between?**

A hook can call it directly. Claude Code 2.1.118, released April 23, 2026, let hooks invoke MCP tools, meaning tools provided by Model Context Protocol servers, through a dedicated hook type. You select it in the hook's definition with:

```
type: "mcp_tool"
```

With that type, the hook itself invokes the MCP tool. The value is spelled `mcp_tool`, in lowercase with an underscore. Support began in 2.1.118, so confirm with `claude --version` that every machine using the hook configuration has that release or a newer one.